# Worked example: recovering from a turn limit in the Python Claude Agent SDK

An agent is asked to analyze a module with `max_turns=5`. If five turns are too few, the run ends with `error_max_turns`. The conversation is still stored as a session, so it can be resumed by ID with a higher limit. The same recovery applies to a run that ends with `error_max_budget_usd`.

```python
import asyncio
from claude_agent_sdk import query, ClaudeAgentOptions, ResultMessage


async def main():
    session_id = None
    finished = False

    try:
        async for message in query(
            prompt="Analyze the auth module and suggest how to refactor it to use JWT",
            options=ClaudeAgentOptions(
                allowed_tools=["Read", "Glob", "Grep"],
                max_turns=5,
            ),
        ):
            if isinstance(message, ResultMessage):
                session_id = message.session_id
                if message.subtype == "success":
                    finished = True
                    print(message.result)
    except Exception as error:
        print(f"Session ended with an error: {error}")

    if finished or session_id is None:
        return

    async for message in query(
        prompt="Finish the analysis",
        options=ClaudeAgentOptions(
            resume=session_id,
            allowed_tools=["Read", "Glob", "Grep"],
            max_turns=20,
        ),
    ):
        if isinstance(message, ResultMessage) and message.subtype == "success":
            print(message.result)


asyncio.run(main())
```

Follow the failing path. The SDK first yields the error `ResultMessage`, and the loop stores its `session_id` because that line runs ahead of the success test. A single-shot `query()` then raises, and the `except` block absorbs the exception. Skipping that block would end the program before the resume.

The `session_id is None` guard covers a different case. Connection and process failures yield no result message at all, which leaves nothing to resume from.

In the second call, `resume=session_id` returns to that exact session, and the agent continues with full context from where it left off. For brevity this script retries after any error result, not only after a limit. TypeScript expresses the same option as `resume: sessionId`.